The hiring-screener skill in Anthropic's Small Business plugin assigns weights to the should-have criteria in its rubric, meaning the scored differentiators that determine ranking. Those weights total 100, and no single criterion may exceed 40. The skill's reference explains the cap by saying that above 40 the rubric is really a one-question screen and everything else is decoration.